The list of tools given to Claude at the start of a run is not fixed when using the Go SDK's beta tool runner for the Claude API. A program might offer a new tool partway through, or withdraw one that is no longer needed. To allow this, put `anthropic.AnthropicBetaInlineTools2026_09_15` in `Betas`. With that beta set, call `AddTools(tool)` to introduce a tool mid-run and `RemoveTools(tool)` to drop one.